The scheduled repository reviewer in the Claude Cookbook, a Claude Agent SDK agent written in Python, does not give identical output on every run. It may phrase findings differently, assign different ids, split one bug into several findings, or add lower-severity observations. The `resolved` list, which holds ids of earlier findings that no longer apply, follows what the code change fixed however the reviewer divided those findings. Proof that a follow-up continued the earlier review is carried by the fields of the `RESUME-LINK` log line.